**Grouping by `tags.claude_apps[cost_code]` and `claude_project_id` together**

Using `claude_project_id` alongside the tag grouping reveals which part of each tag value's cost comes from projects. In the Python SDK, the argument to `client.beta.organization.analytics.cost.list` becomes:

```python
group_by=["tags.claude_apps[cost_code]", "claude_project_id"]
```

For each value, the rows that have a project ID are added up to give the project part. Check the limits on grouping by `tags.claude_apps` before adding this dimension. The report is a Usage and Cost Analytics API beta for eligible Claude Enterprise organizations.